**Q: Reviewing a pull request for our self-hosted Claude Managed Agents config. It adds `inference.foundry.base_url` next to the existing `inference.foundry.resource`. Approve?**

Ask for a change, because the `foundry` provider takes one of those two settings, not both.

`inference.foundry.resource` (`CMA_INFERENCE__FOUNDRY__RESOURCE`) holds the name of the Foundry resource, and by default the server sends calls to `https://<resource>.services.ai.azure.com/anthropic`. `inference.foundry.base_url` (`CMA_INFERENCE__FOUNDRY__BASE_URL`) replaces it when you reach the resource at some other address, such as a proxy.

If the goal of the pull request is a different address, it should remove the resource line and keep only the URL. Also check that the URL ends in `/anthropic`.

```yaml
inference:
  provider: foundry
  foundry:
    base_url: "https://<proxy-host>/anthropic"
```